**Q: What does Claude suggest doing once a cash-flow-snapshot forecast is finished?**

After one line saying the forecast is built and the risks are named, the cash-flow-snapshot skill in Anthropic's small-business plugin has Claude offer the single most relevant next step, plus at most two others. If a payroll crunch was flagged, "can I make payroll" runs `/plan-payroll`. "Who owes me money?" runs `invoice-chase` to pull collections forward. "Close the month" runs `/close-month`, so the next forecast runs on clean books. Three offers is the maximum, and Claude is told never to repeat an offer that the owner declined in the same session.